Claude Fable 5.1 was matched by the model one tier below it on one of Anthropic's coding subsets. The lower model ran at its default effort and cost a fraction as much. The reason was saturation: both models largely saturate that subset, which leaves the stronger one little room to score higher. Where two Claude models both saturate a workload in this way, the cheaper of them wins on cost per completed task. The result comes from a single subset, so price candidates on the application's own traffic.